"No more than today's cost" allows for noise when latency changes to a Claude API workload are weighed on an eval. A configuration (a combination of model, effort and thinking) whose cost per task is within the noise of the current cost meets that condition. A ceiling the user sets is interpreted identically, and it is checked against the configuration as a whole. That ceiling is the cost limit per task, decision rule 3 of a measured latency search.